Owen is a blind software engineer who works in the terminal with assistive software that speaks the text on screen. He wants Claude Code to present its interface as plain text, and he wants to hear when the permission mode changes.

Claude Code 2.1.208 added screen reader mode, an opt-in plain-text rendering for screen reader users. Because it is opt-in, Owen turns it on in one of three ways. He can run:

```bash
claude --ax-screen-reader
```

He can set the environment variable `CLAUDE_AX_SCREEN_READER=1`. Or he can add this entry to settings:

```json
"axScreenReader": true
```

Claude Code 2.1.210 extended the mode: it announces permission mode changes aloud when the user cycles modes with Shift+Tab. On 2.1.210 or later, Owen presses Shift+Tab and hears the change announced.